**Q: My state machine advances one step per tool call. After porting to Claude Fable 5.1, how many calls per response should I plan for?**

Zero or one, provided you send this in the Claude API request:

```json
"tool_choice": {"type": "auto", "disable_parallel_tool_use": true}
```

That caps a response at one tool call and keeps working on models that reject forced tool use, including Claude Fable 5.1 and Claude Opus 5.6.

The lower bound is what you lose. "Exactly one call" came from combining `disable_parallel_tool_use` with `tool_choice` type `any` or `tool`, and both types return a 400 on these models. Give your state machine a branch for the zero case: say in the prompt which tool you expect, detect a response without a call, and retry it.